Yusuf administers internal tooling at a university. Two departments each want a different extra way of authorizing access to the same Model Context Protocol (MCP) server. Assuming the two mechanisms would clash, he has started planning a duplicate server for each department.

The duplication is unnecessary if both mechanisms are MCP authorization extensions, the add-ons that define additional authorization mechanisms beyond the core protocol. The MCP authorization specification (version 2026-07-28) describes these extensions as composable. They are modular and designed to work together without conflicts, which allows one implementation to adopt multiple extensions simultaneously.

Yusuf looks up both mechanisms in the MCP Authorization Extensions repository at https://github.com/modelcontextprotocol/ext-auth, where the supported extensions are listed. If both appear there, the developers can adopt the two in a single server. Adoption stays optional, and core protocol behavior is preserved because extensions are additive.